Kenji uses Claude Code cloud sessions on a Max plan and has hooked up several outside tools. Each time he adds one, he hunts down its server address and pastes it into his list of permitted sites, assuming it would be blocked otherwise.

He can skip that chore. Those tools are MCP connectors, and in a user's own cloud environments an enabled connector works without its host appearing in the **Allowed domains** field. The reason is the path: connector traffic goes through Anthropic's servers, not the session's network allowlist.

It follows that leaving a host off the list won't restrict a connector in Kenji's environments. To limit which tools Claude can reach, he turns off the connectors he doesn't need. Shared environments, which Owners provide on Team and Enterprise plans, can behave differently: under certain network settings, sessions there can start without connectors whose hosts aren't listed.